**`ANTHROPIC_BETAS` and the effort beta value**

`ANTHROPIC_BETAS` is a variable through which a Claude Code developer sets `anthropic-beta` values. When it lists `effort-2025-11-24`, Claude Code keeps sending that value, even though it would otherwise drop the effort beta value after a rejection. If the upstream provider behind an LLM gateway rejects the value, that developer keeps getting the `400`. The fix is for the developer to remove the `effort-2025-11-24` entry from the variable.